**Off-limits items are a hard constraint**

Off-limits items, in the `/claude-api hillclimb` workflow for improving a Claude-powered app against a fixed eval, are the parts of the prompt or code that must be left alone even when changing them looks likely to help. The user names them before the loop starts, and the list binds every round as a hard constraint. The question is still asked when the user sets the scope to "whatever moves the target," since something is almost always protected. Typical entries are a compliance disclaimer, a tone requirement, or a tool that is contractually required.